A call to `take_finished(seconds)` in Anthropic's Python async tool loop example for the Claude Messages API begins by waiting up to `seconds` for the first running call to complete. It then walks through `running`, the dict from `tool_use_id` to future, and passes over every future that is not done. Several final results can come back together, and the list is empty when the timeout passes with nothing finished.

```python
futures.wait(running.values(), timeout=seconds, return_when=futures.FIRST_COMPLETED)
results: list[ToolResultBlockParam] = []
for tool_use_id, future in list(running.items()):
    if not future.done():
        continue
```